Having inherited a florist's bouquet-planning backend with no handover notes, a developer reads the outbound request logs and finds three paths repeating. She wants to know what they belong to and whether each treats data differently.

```
/v1/agents
/v1/sessions
/v1/environments
```

All three are endpoints of Claude Managed Agents, Anthropic's beta agent harness. An agent is the model, system prompt, tools, MCP servers, and skills; an environment configures where sessions run; a session is a running agent instance within an environment.

They share one data handling status. They are not eligible for HIPAA, which holds for all Managed Agents sub-features. They are not eligible for Zero Data Retention (ZDR) either, except for self-hosted Managed Agents under Legacy ZDR. Sessions are stateful resources whose transcripts persist until deleted. A single entry in her notes covers the three paths.